**Two tunnel stacks on one machine need different names**

A machine that already runs a tunnel stack can lose that stack's containers, and possibly its files, when a second install reuses the directory name. For a Docker Compose host being added to a Claude Enterprise MCP tunnel, the standard commands are `mkdir -p mcp-tunnel/config && cd mcp-tunnel` for the deployment directory and `sudo install -d -m 0700 -o 65532 -g 65532 data` for the data directory. Where a stack is already running from `mcp-tunnel`, pick a different install name.